The technical founder of a young startup has far more feature requests and bug reports than people to handle them. She wonders whether any company at an early stage has kept a wide product running without a large staff, and what helped.

Base44 is one reported example. It is a platform that turns natural language descriptions into working applications for people who don't code. According to Anthropic's case study on the company, Claude enabled a very small team to build and maintain a much broader surface area of functionality than would otherwise have been feasible at that stage. The case study spells out what that functionality included: features, fixes and iterations.

The claim covers upkeep as well as new work, which matches the founder's backlog. It is also limited to that stage of Base44's growth, and the case study lists it under scalability of product development.